A developer building a product on the Agent SDK, or any other service that interacts with Claude's capabilities, has to pick how it authenticates. The OAuth login tied to Claude subscription plans is the wrong choice, because it is intended for subscribers' ordinary use of native Anthropic applications such as Claude Code. The developer should use API key authentication through Claude Console or a supported cloud provider. When it is unclear what a particular use case allows, the developer can contact Anthropic sales.